**Adding or dropping a repository after a session has started**

If an agent turns out to need another GitHub repository partway through its work, or one mounted repository should be removed, the way to do it in Claude Managed Agents (beta) is to create a new session with the desired list. Mounted repositories remain attached until the session's lifetime ends. The new session takes its repositories from the `github_repository` entries in its own `resources` array.